A market research dashboard shows a live reasoning meter while Claude drafts a report. The meter jumps up and down, sometimes prints "null", and never matches the cost figures that finance tracks. The developer has been displaying each incoming number as though it were the total.

The numbers come from the beta estimated token count, enabled by the `thinking-token-count-2026-05-13` header, which puts `estimated_tokens` on streamed `thinking_delta` events. Each value is an increment: roughly how many reasoning tokens were produced since the previous estimate. An event without an estimate carries `null`. The meter should skip nulls and sum the rest:

```python
def add_estimate(total, delta):
    estimate = delta.get("estimated_tokens")
    return total if estimate is None else total + estimate
```

This Python helper takes the event's parsed `delta` object. The sum is approximate and suits display. Cost reporting should take billed tokens from `usage`.